`user_profile_id`, the body field that attributes a request to an end customer, must be added by hand with an earlier SDK version on Amazon Bedrock `bedrock-runtime`. The option for doing so is `extra_body`, with these names in other languages:

| Language | Option |
|---|---|
| Ruby | `request_options: {extra_body: {...}}` |
| TypeScript | `body` |
| PHP | `extraBodyParams` |
| Java | `.putAdditionalBodyProperty()` |
| Go | `option.WithJSONSet()` |
| C# | `MessageCreateParams.FromRawUnchecked()` |
| Rust | `.extra_field()` |

TypeScript and C# differ from the rest: their option replaces the whole body, so supply every request field together with `user_profile_id`.